What a platform should have at the end of API-based profile setup for Enterprise Frontier Safeguards (EFS) is a marked user profile whose ID is saved with the customer record. Getting there depends on the starting point. An existing profile only needs marking. A customer with no profile needs one created and then marked, or both in a single request. The marking itself uses the request that also serves zero data retention (ZDR).